Get Token Usage By Dimension is a beta endpoint of the Claude API, called as `GET /v1/organizations/analytics/usage`, that reports token usage across a date range. Two request headers belong to it. `anthropic-beta` is typed as an array of `AnthropicBeta` values, and `anthropic-version` is an optional string. Of the two, only `anthropic-version` is marked optional. Callers need an API key with the `read:analytics` scope, or an Admin API key.